**Office hours: does a help desk agent need a grader?**

*Junior engineer:* Our help desk agent on Claude Managed Agents, the beta, has to be accurate. I read that an outcome comes with a grader, so I planned to define one for every answer.

*Senior engineer:* The grader is real. With an outcome, you supply a task and a rubric through `user.define_outcome`, and a separate grader with its own independent context window scores each iteration and tells the agent which criteria still have gaps. That machinery is meant for a deliverable, though. An agent answering a stream of questions or requests uses plain `user.message`.

*Junior:* Then I could add a checker agent, or have our client re-check each reply in a loop.

*Senior:* Skip both. For conversational sessions, Q&A, support and solvers, the rule excludes a per-answer outcome, checker agents and a client re-check loop, however much accuracy matters.

*Junior:* We also have a scheduled run that escalates old tickets in our tracker each night. That one has a clear finish.

*Senior:* Its work is changing records in an outside system, so it starts with `user.message` too. Filing tickets and closing them fall in the same group.

*Junior:* Next month that run will also write a backlog report and post it to our channel.

*Senior:* At that point it gets an outcome. A run that produces an artifact such as a report, a dataset or a PR keeps one even when it then emails or posts the result. If a run both edits records and produces an artifact, the artifact decides.